**Q: My company still has the old version of Claude's memory. Where do I switch it on?**

In Claude's legacy memory experience, which a small number of Team and Enterprise organizations still use, the memory toggle is in Settings > Your Claude. If your account shows the older Settings layout, look in Settings > Capabilities instead. Legacy memory lets Claude build context from your chat history, and it applies to chats on the web, Claude Desktop and Claude Mobile, but not currently to Cowork.

Enterprise plan members have one extra condition: they can enable memory individually only when an Owner has enabled it for the organization. If the Owner has it turned off, you can't switch it on for yourself.